The `termination-review` skill in the employment-legal plugin of Anthropic's claude-for-legal repository lists limits on its own role under "What this skill does not do". It does not make the termination decision: "It checks the decision." It also does not have the termination conversation with the employee, because the manager does that. The skill's contribution is the review that runs before the decision is final.